Project-level separation is how untrusted workloads are kept apart when you self-host Claude Managed Agents (beta) on Claude Models on Google Cloud (Anthropic managed). Give each untrusted workload a Google Cloud project of its own. Creating separate workspaces inside a shared project does not achieve the same thing, since the IAM role held by the worker applies to every workspace in that project and the workspaces place no limit on what it can reach.